**Q: How do I record which data a calculated value came from in Allotrope Simple Model output?**

Attach a `data-source-aggregate-document` to the calculated value. The field classification guide in the Bio-Research plugin's instrument-data-to-allotrope skill says calculated values in the Allotrope Simple Model (ASM) must always be linked this way. The aggregate holds a `data-source-document` array, and each entry has a `data-source-identifier` and a `data-source-feature`. It sits beside `calculated-data-name`, `calculated-result` (a value and a unit) and `calculated-data-identifier`:

```json
{
    "calculated-data-name": "DIN",
    "calculated-result": {"value": 5.8, "unit": "(unitless)"},
    "calculated-data-identifier": "TEST_ID_147",
    "data-source-aggregate-document": {
        "data-source-document": [{
            "data-source-identifier": "TEST_ID_145",
            "data-source-feature": "sample"
        }]
    }
}
```

This record states that DIN 5.8 was calculated from the sample at `TEST_ID_145`.